The Claude marketplace listing for Adobe Journey Optimizer (AJO) describes four things users can do with the plugin from Claude. They can check the statuses of journeys and campaigns, surface drafts that are stopped or orphaned, spot issues in channel configurations, and review their orchestration portfolio. One condition accompanies these uses in the listing: "The AJO MCP server is in beta."